**Q: Where's the OpenAPI spec for Zoom Clips, and what's the base URL?**

The Clips reference (`clips.md`) in the rest-api skill of the partner-built Zoom plugin for Claude names both. The canonical OpenAPI JSON, the machine-readable description of the Zoom Clips API, and the base URL are:

```text
OpenAPI JSON: https://developers.zoom.us/api-hub/clips/methods/endpoints.json
Base URL:     https://api.zoom.us/
```

The JSON document lives on Zoom's developer site, `developers.zoom.us`, while the API's base URL uses the host `api.zoom.us`. The endpoint inventory in `clips.md` mirrors that OpenAPI document. For authentication details, the same reference points to a separate file beside it, `authentication.md`. The plugin is kept in the anthropics/knowledge-work-plugins GitHub repository.